**Q: I'm new to this. What does Workload Identity Federation on the Claude Platform actually take the place of, and why would that matter to me?**

It takes the place of static API keys. With Workload Identity Federation (WIF), the Claude Platform issues a credential at request time, and that credential is both short-lived and scoped. The practical result, as Anthropic describes it, is that there are no static Anthropic credentials to create, rotate or leak. Your workload proves who it is with an identity it already has, for example a Kubernetes service account or an Azure managed identity, and the Claude Platform issues it a short-lived access token in exchange. WIF became generally available on June 17, 2026.